**If one repo entry is bad, does the Claude Tag API save the rest?**

*I expected a partial save, but my Bundle looks unchanged. I sent `acme/*` and `acme/api` together for write access.*

No partial save happens. Update Bundle Repositories in the beta Claude Tag API (Claude Enterprise organizations only) stores nothing when it refuses even one entry.

Your request broke a rule: the write access list can't contain an `owner/*` wildcard alongside a repository of that same owner. Send either `acme/*` or the individual repositories.

A related rule spans both lists. The read-only list can't name a repository covered by the write access list in the same request, so this body is also refused:

```json
{"repositories": ["acme/*"], "read_only_repositories": ["acme/api"]}
```